**A 400 when updating a Claude Tag Bundle managed in claude.ai**

A 400 response is what the beta Claude Tag API returns when a caller tries to update a Bundle that is managed in claude.ai, as some Bundles are. (A Bundle holds instructions, Plugins and repository access and is attached to Slack channels or workspaces.) A related rule settles competing writes: if two updates are sent, the one that comes later wins. Both behaviors belong to three endpoints, namely Update Bundle, Update Bundle Plugins and Update Bundle Repositories.